Check the package list before you ship your own sandbox image for self-hosted Claude Managed Agents workers. Confirm that Git is at 2.38 or later, since older versions don't meet the requirement, and that `curl` and `jq` are installed. The list has one more entry, which exists because the worker's `grep` tool performs its searches with it: ripgrep. Kubernetes images add an `nc` that supports `-z`, `-w`, and IPv6.